The nightly build for a natural-language-to-SQL tool on the Claude API includes a step that opens the eval report's data file and looks for a list of loading problems. It never finds one, and the developer wonders whether diagnostics exist at all.

They exist, but not in that file. In the hillclimb eval report tooling, the adapter that reads run data returns three diagnostic fields from `load()` in memory: `warnings` (string[]), `errors` (string[]) and `trace_stats` (object[]). `build-report.mjs` prints them to stderr under `--check` only. All three are stripped before `state.json` or `report.html` is written, because they can carry absolute paths and filesystem error text.

The nightly step should run `build-report.mjs` with `--check` and capture stderr. Searching `state.json` or `report.html` for these top-level diagnostics will find nothing.